**Mock interview: capacity for a large workflow run**

*The candidate is asked about dynamic workflows in Claude Managed Agents (beta), where an agent writes a program and a run executes it across many threads.*

**How much parallel load can one run create?**
Up to 64 threads work at once, though the API doesn't guarantee that number. At the ceiling the run waits for a thread to finish before creating another. There's also a lifetime cap: asking for more than 1,000 agents ends the run with `thread_limit_error`.

**Does that load get its own rate limit?**
No. Each thread's model requests count toward the organization's Messages API rate limits for the model that thread uses, together with all our other traffic. I'd leave room for the run in those limits or request higher ones.

**A thread stops, and a `session.error` on its own stream has a message naming a rate limit. What happened?**
It met the server's limit on how much all of the organization's sessions do each minute. I'd wait a minute and then ask the agent to continue.

**Does that change with async tools?**
Yes. With async tools, the server retries a tool call that meets this limit.

**How would you monitor the run without adding a problem?**
I'd follow the session's event stream. Retrieving or listing the session, its threads and their events counts toward the read limit for Managed Agents endpoints, so a polling loop spends that allowance.